A short-term API key for Claude Platform on AWS is a temporary alternative to SigV4 signing, passed to the client as `api_key`. Its lifetime is the shortest of three limits: the duration requested, the expiry of the underlying credential, and 12 hours. A key requested for 8 hours from a credential that expires in 2 hours is therefore valid for 2 hours.